A team that runs one Messages API agent on Amazon Bedrock, Amazon Bedrock (bedrock-runtime), the Claude API, Claude Models on Google Cloud (Anthropic managed) and Claude Platform on AWS may want a model that can think after tool results on all five without a beta. The choices are Claude Haiku 5.5, Sonnet 5, Sonnet 5.5, Opus 4.7, Opus 4.8, Opus 5, Opus 5.5, Fable 5 and Fable 5.1. Each has available status on those platforms for interleaved thinking, the feature that provides this reasoning.